**Q: Quick sanity check: "sandbox-safe" and "sandbox-risky" as two environments in one self-hosted Claude Managed Agents deployment. Isolated from each other?**

They are not. A deployment serves one tenant at one trust level, and environments inside it don't keep trust levels apart. There are two reasons. First, the server API key reaches every environment. Second, every caller with a role can run sessions in every environment, and those sessions get whatever network and files that environment's workers can reach. A caller you meant to confine to one environment can therefore start a session in the other.

To separate the two workloads, give each trust level its own deployment, with its own database, server API key, and workers.